**`mcp__memory` in `disabledBuiltinTools`**

`mcp__memory` is the entry that an administrator of Claude Desktop on third-party (3P) adds to the `disabledBuiltinTools` configuration key to switch memory off for every user. Memory here means the short Markdown notes in which Claude records working preferences, project context, and corrections and which it reads at the start of later sessions. The entry takes effect in Claude Desktop 19.9903.0 or later. A device that runs an earlier version keeps memory on even when the entry is in the list.